Dispatchers at a school-bus contractor rely on a homemade script that clicks fixed screen positions in a desktop routing program, then switches to a fuel supplier's website. The script breaks whenever a window moves, and the developer wants an agent that works the interface itself.

On Claude Platform, operating a user interface is the job of computer use, and Claude Sonnet 5 supports it in two forms: the `computer_toolset_20260801` toolset and the `computer_20251124` tool version. Either one fits the desktop routing program. The fuel order is a task inside webpages, and for that Claude Sonnet 5 also supports the browser use tool, identified as `browser_toolset_20260801`. The developer can pick one of the two computer use identifiers for the desktop part and the browser toolset for the supplier's site.